A quality assurance manager has money for one AI project and must decide which part of the release process to start with.

Palo Alto Networks faced that choice before adopting Claude on Google Cloud. According to its Claude Platform case study, the engineering team mapped the entire software delivery process before evaluating any AI solutions, looking for where developers spent most of their time and where errors were most likely. Developers spent 30-35% of their time in initial development, and that phase was also where the most critical issues emerged. Gunjan Patel, Director of Engineering, explained the cost of missing them: "If a bug is found later, that's what costs money and reputation and customers are not happy." On that basis, the team focused its AI implementation on the early development stages.